**Resubmit for review** puts a rejected plugin submission back through the checks of Anthropic's directory. It is needed because the directory stops scanning a submission once it has been rejected. In the developer portal at claude.ai/directory/manage, the steps are:

1. On the plugin's **Review** tab, read any changes the reviewer listed under **Requested changes**.
2. Update the plugin and push the fix.
3. Select **Resubmit for review** on the same tab.

Every check runs again on resubmission. A developer who wants to appeal the rejection has to do so before editing or resubmitting the plugin.